A transport binding in Model Context Protocol (MCP) revision 2026-07-28, meaning the layer that frames and delivers messages, MUST carry traffic in two directions. From client to server it delivers requests and notifications. From server to client it delivers responses and notifications. Those are the only directions that exist: servers do not initiate JSON-RPC requests, and clients do not send JSON-RPC responses.